**I add a short reminder to the latest user turn and remove it on the next request so reminders don't pile up. Could that be why Claude API thinking blocks stop verifying?**

Yes. Preserved thinking includes a prefix check, which requires the conversation ahead of a replayed `thinking` block to match what was sent before. A reminder that appeared in a user turn became part of that conversation, so deleting it on the following request is an edit. Inserting a text block into an earlier turn after the fact is an edit too.

The diagnosis reports `reminder_stripped`, `history_block_stripped` or `block_inserted`, with kind `blocks_removed` or `blocks_inserted`. Regex strips of reminder tags and inject-then-strip helpers are the typical sources. Once a reminder has been sent, leave it in place.